`source` is the object in an Inference hooks prompt frame that reports where a governed request came from. The prompt frame is the JSON body Anthropic sends to a Claude Enterprise organization's AI security server before inference starts. Within `source`, `application` names the Claude product and `client` names the kind of app.

```json
"source": {
  "application": "claude-ai",
  "client": "web"
}
```